# Checking before acting in Zoom AI Companion code for Windows

The AI Companion examples in the partner-built Zoom plugin, found in Anthropic's knowledge-work-plugins repository, guard their Zoom Meeting SDK for Windows calls with checks. The form of the check depends on the operation.

One form is an availability test with a bool out-parameter. AI Query, the question-and-answer feature for meeting content, may have a legal notice. The app asks the `IMeetingAICompanionQueryHelper` whether one is available, and only then fetches the two strings and displays the notice to the user.

```cpp
bool isAvailable = false;
queryHelper->IsAICompanionQueryLegalNoticeAvailable(isAvailable);
if (isAvailable) {
    const zchar_t* prompt = queryHelper->GetAICompanionQueryLegalNoticesPrompt();
    const zchar_t* explained = queryHelper->GetAICompanionQueryLegalNoticesExplained();
}
```

A second form is a pair of tests on `IMeetingAICompanionController`. Turning on every AI feature passes through `IsTurnOnAllAICompanionsSupported()` and then `CanTurnOnAllAICompanions()` before the argument-free `TurnOnAllAICompanions()` is called.

Smart Summary, the meeting summary feature, uses a third form that inspects the handler delivered with a state callback. `EnableSmartSummary()` runs inside `onSmartSummaryStateSupportedButDisabled`, and `StartSmartSummary()` inside `onSmartSummaryStateEnabledButNotStarted`, under the same condition:

```cpp
if (handler && !handler->IsForRequest()) {
    handler->StartSmartSummary();
}
```

Problems surface through separate callbacks: `onSmartSummaryStateNotSupported()` for a meeting lacking support and `onFailedToStartSmartSummary(bool bTimeout)` for a start that failed.

The simplest guard is a null test. The plugin's `SmartSummaryManager` class saves the `IMeetingStopSmartSummaryHandler*` that arrives with `onSmartSummaryStateStarted`. Its `StopSummary()` method calls `StopSmartSummary()` only when that saved pointer is non-null, and then sets the pointer to `nullptr`.